Data kept in Apple Health can reach Claude through a set of seven tools. Sleep and workouts match `apple_health_get_sleep` and `apple_health_get_workouts`. Heart rate variability and resting heart rate match `apple_health_get_hrv` and `apple_health_get_resting_hr`. The remaining three are `apple_health_get_vo2max`, `apple_health_get_body_composition` and `apple_health_get_run_stream`. All seven appear in the tool list of athletedata, a fitness plugin in the Claude marketplace.